An on-call reliability engineer is drafting a runbook for an agent that uses the tool search tool in the Claude Messages API. He wants a heading for every way a search result can report an error, with none missing. The type `ToolSearchToolResultErrorCode` gives the full set, and it has four values:

- `"invalid_tool_input"`
- `"unavailable"`
- `"too_many_requests"`
- `"execution_time_exceeded"`

His runbook therefore gets exactly four headings. He takes care not to copy the list from a neighboring tool, because those lists differ. `BashCodeExecutionToolResultErrorCode` has the same four values plus `"output_file_too_large"`, and `TextEditorCodeExecutionToolResultErrorCode` has the same four plus `"file_not_found"`. Neither extra value belongs to `ToolSearchToolResultErrorCode`.